**What if Claude answers without calling Wolfram Alpha?**

*Suppose the first reply has no tool request at all. Does the cookbook's chat function break, and which part of the reply does it return?*

That case has its own branch. In the Claude Cookbook's Python recipe for Wolfram Alpha (April 3, 2024), `chat_with_claude` makes a second API call only when `message.stop_reason == "tool_use"`. For any other stop reason it runs `response = message`, reusing Claude's first reply. Both paths then reach the same loop:

```python
final_response = None
for block in response.content:
    if block.type == "text":
        final_response = block.text
        break
```

The function returns the `text` of the first content block whose `type` is `"text"` and stops looking after that. When no text block exists, `final_response` stays `None`.